**If streaming errors from the Claude API need special handling, should I delete my status and connection branches from the streaming code path?**

Keep them. Special handling applies to failures after the stream has started. A streaming request that fails earlier raises exactly the errors a non-streaming call would, so branches for an error code, an HTTP status or a connection failure still work. With the latest Python SDK:

```python
import anthropic

client = anthropic.Anthropic()

try:
    with client.messages.stream(
        model="claude-opus-5-6",
        max_tokens=1024,
        messages=[{"role": "user", "content": "Hello, Claude"}],
    ) as stream:
        for text in stream.text_stream:
            print(text, end="", flush=True)
except anthropic.RateLimitError as e:
    print("Rate limited. Request ID:", e.request_id)
except anthropic.APIStatusError as e:
    print(e.type, e.api_message)
```

Here a 429 returned before streaming begins lands in the first branch, while an in-stream error event lands in the second.